Checking against what changed is a step in the Claude Cowork metrics narrative workflow. Once Claude has isolated the driver of a metric change, it compares that finding with the changelog and Linear over the same time window. The comparison turns a correlation into a causal hypothesis that the team can act on, which is more than a chart showing a number going down.